There is no read-only version of the Members page in Claude Enterprise organization settings. A member with the "Custom" role either has manage access to it or doesn't see it. Inviting people, removing them, changing their roles, and handling pending invitations all come from one custom role permission, User Management, which exists only at the Manage level. Granting or revoking the Owner, Admin, or Primary Owner built-in roles falls outside what it allows.